**`inferenceBedrockRegion`**

`inferenceBedrockRegion` is a string configuration key in Claude Desktop on 3P (Claude Desktop using a third-party inference provider), available since version 1.2581.0. It sets the AWS region for the Bedrock runtime endpoint and carries the label **AWS region**. An example value is `us-east-1`. It is one of the three `inferenceBedrock*` keys that apply to the Amazon Bedrock Mantle provider.